**Limits of `permissionDecision: "allow"` in Claude Code**

`permissionDecision: "allow"`, returned by a Claude Code `PreToolUse` hook, skips the permission prompt for a tool call, but not in every case. The prompt remains for actions that no permission mode auto-approves and for reads from network paths. Tools that an Agent SDK app marks `always_ask` also still need approval, unless the permission mode approves the call. For `AskUserQuestion` and `ExitPlanMode`, `"allow"` has to be paired with `updatedInput`. Deny and ask permission rules are evaluated whatever the hook returns.